**Before I click Move to project on a local session in the Claude desktop app, what exactly gets copied or sent?**

The copy that becomes a thread in your Claude Code project (public beta) contains your messages, including anything you pasted, and Claude's replies. It also carries details such as the session's title, folder path, remote host, and tool names. Files you attached can move too, apart from code and text files in the session's folder.

Some information is sent before the move itself. The app sends the repository's address and any remote host name to Anthropic when you open the menu, and also when you move the session. Tool output doesn't move, and neither do the folder's code and text files.